**I'm sorting Anthropic's changelog entries for our team's notes, and I can't remember how the one about `ant apply` was categorized. Which labels does it carry?**

It carries three. Anthropic's changelog lists the `ant apply` feature with CLI as its surface, Engineering as its department, and API as its account type. The entry is dated September 3, 2026 and is titled "Manage agents as code with ant apply." It announces that version 1.30.0 of the ant CLI added `ant apply`, a command for which a developer describes agents, environments, skills, memory stores, and deployments in files in a repository, runs the command, and approves the plan it prints.